The setting-lock principle in the QuickDesign skill (anthropics/claude-plugins-community) covers video segments that take place in the same setting as the avatar photo. In that case the prompt should not re-list scene tokens, the words describing the surroundings. The skill explains that `nano-banana-2` reads details such as cream walls, a plant in the corner or soft natural daylight as a fresh scene description and re-paints them even when the photo already shows them, so drift accumulates.